**Sizing `--retire-at`**

`--retire-at` gives a Claude Code self-hosted runner a retire time, and using it means allowing extra time before the host stops. The gap between the retire time and the host's stop must cover three things: typical turns finishing, the wait for background tasks, and the shutdown time the runner logs at startup (80 seconds at defaults). Compute the retire time at each launch, for example as the output of this command plus the runner's intended lifetime:

```bash
date +%s
```

Self-hosted environments, where runners execute cloud sessions in your network, are in public beta on Team and Enterprise plans.